`web-converter` belongs to ONLYOFFICE Developer Tools, a plugin of agent skills in the Claude marketplace. The skill gives guidance for calling the ONLYOFFICE Docs Conversion API, v8.2.0 and later. This API converts a document from one format to another, for example docx to pdf or csv to xlsx, through a POST request that is either synchronous or asynchronous.